# How to prepare for Zoom OAuth work with the Zoom plugin

These steps follow the `zoom-oauth` skill, the authentication reference in the Zoom plugin of anthropics/knowledge-work-plugins.

1. **Begin with `setup-zoom-oauth`.** The `zoom-oauth` skill carries the setting `user-invocable: false` and acts as background on Zoom auth and token lifecycle behavior. It says to prefer `setup-zoom-oauth` first, and to turn to `zoom-oauth` afterward for exact details on flows, scopes and errors.

2. **Identify the use case and its app type.** Four authorization use cases exist: Account, User, Device and Client Authorization. Account Authorization calls for a Server-to-Server app. The remaining three call for a General app. The page `concepts/oauth-flows.md` explains which flow to use and how each works.

3. **Create the app.** A Zoom app created in the Zoom Marketplace, at marketplace.zoom.us, is the first prerequisite.

4. **Collect the credentials.** The Client ID and Client Secret are prerequisites as well. For Server-to-Server (S2S) OAuth, also have the Account ID at hand.

5. **Read up on token handling.** Expiration, refresh and revocation are the subjects of `concepts/token-lifecycle.md`. The skill's production examples, linked at `examples/s2s-oauth-redis.md`, are described as covering Redis caching, MySQL storage and auto-refresh.

6. **Know where to look when something fails.** Before deep debugging, work through the preflight checks in `RUNBOOK.md`, the 5-minute runbook. Error codes in the range 4700-4741 are handled in `troubleshooting/common-errors.md`.